The `settings` object in the zoom-cobrowse-sdk skill's customer example configures annotation and masking for the Zoom Cobrowse SDK. `allowAgentAnnotation` and `allowCustomerAnnotation` are both `true`, so agent and customer can each draw. `piiMask` names the selector `.pii-mask` and the mask type `custom_input`, so sensitive input fields given the `pii-mask` CSS class are masked from the agent.

```javascript
const settings = {
  allowAgentAnnotation: true,
  allowCustomerAnnotation: true,
  piiMask: {
    maskCssSelectors: ".pii-mask",
    maskType: "custom_input"
  }
};
```